**I've got Claude Tag's Amplitude connect form open with the sign-in option chosen. What's left, and how do I know it saved?**

Click **Sign in with Amplitude**, which sits at the bottom of the form. A sign-in window opens, where you log in as the dedicated Amplitude user you created for the connector (not your own account) and approve access. Once the sign-in finishes and the window closes, the connector is saved. Amplitude's connector page then opens, and the credential you just added carries a **New** label. If it's your first Amplitude credential added from the **Claude's connectors** tab, it's already on in every workspace and channel at that point.